**Tasks still limited after a Windows rollout of Claude Desktop on 3P**

A Windows user can end up with only tasks that run without Claude's virtual machine even though the `.msix` package of Claude Desktop was provisioned on the device. In a task, Claude works with files and tools on the user's device, and without the virtual machine it can do less. One cause in a Claude Desktop on third-party (3P) deployment is an older copy that provisioning leaves untouched and that the user keeps opening. That copy, which should be removed, is the legacy `.exe` install.